**Q: Taskrabbit connector for Claude: pricing depends on where I am, and it covers home services, right?**

Yes on both points. The Taskrabbit Booking Assistance listing on the Claude marketplace names location-based pricing among the currently supported capabilities of the Taskrabbit MCP connector, the integration that lets Claude look up Taskrabbit services. Two other capabilities appear alongside it. One is availability checks, which establish whether a service is offered in the user's location. The other is scoping conversations, in which Claude asks about details such as room count and space type to understand the user's needs. The listing describes these capabilities as supported "across Taskrabbit's range of home services."